Fatima, a QA lead, has Claude Code tasks on company hosts call a staging site with a login cookie and links that carry tokens. She is writing a team note on what leaves the network now that a credential-adding proxy handles those calls, and her draft lists only the conversation.

The draft is incomplete. Her company runs a Claude Code self-hosted environment (public beta, Team and Enterprise plans, off by default) with a self-hosted Agent Proxy, which is in public beta and needs Claude Tag. Prompts, responses and tool results go to `api.anthropic.com` in any case. When sessions go through the Agent Proxy, Anthropic also receives the proxy's checks of requests and the GitHub traffic the proxy relays.

What Anthropic receives can include secrets that sessions send, such as cookies, API keys in headers and query-string tokens. Fatima's note should list those too.